An admin panel for an essay-feedback platform lists its Message Batches, groups of Claude requests submitted together. The designer wants a "Load more" button that fetches additional rows only when clicked and hides when nothing remains.

Looping over the list would fetch every page automatically. The Anthropic Python SDK offers finer control through three methods on the page object. `.has_next_page()` tells whether another page exists, `.next_page_info()` gives the details used to fetch it, and `.get_next_page()` performs the fetch.

```python
from anthropic import Anthropic

client = Anthropic()
first_page = client.messages.batches.list(limit=20)

if first_page.has_next_page():
    print(first_page.next_page_info())
    next_page = first_page.get_next_page()
    print(len(next_page.data))
```

On `AsyncAnthropic`, two calls need `await`: `await client.messages.batches.list(limit=20)` and `await first_page.get_next_page()`. The button's visibility can follow `.has_next_page()`, and its click handler can call `.get_next_page()`.